A contractor on an older Claude Code install uses Google Cloud's Agent Platform. His requests start failing with `Please run /login`. He follows the advice several times and nothing improves, while a teammate with the same problem sees a message about Google Cloud credentials.

The version accounts for the difference. Before Claude Code v2.1.273, a 401 from Agent Platform showed the generic `Please run /login` or `Failed to authenticate` message instead of `Google Cloud credentials expired or invalid`. That generic advice can't refresh Google Cloud credentials.

A 401 is how Agent Platform reports credential expiry, so he has to renew the Google Cloud credential itself. With application default credentials, he runs this command, completes the sign-in and retries:

```bash
gcloud auth application-default login
```

With a service account key file, he confirms that `GOOGLE_APPLICATION_CREDENTIALS` points at a valid key.